To state when a skill applies, the sample plugins of Anthropic's create-cowork-plugin skill (knowledge-work-plugins repository) quote trigger phrases, meaning words a user might actually say. "Fix lint errors" and "summarize this meeting" are two of them. The phrases go in a `description` field beside `name` in YAML frontmatter, while the Markdown underneath carries the instructions or reference knowledge. Both parts make up each skill's `SKILL.md`, as in this opening:

```markdown
---
name: review-changes
description: >
  Review code changes for style and quality issues. Use when the user asks to
  "review my changes", "check this diff", "review for style violations", or
  wants a code quality pass on uncommitted work.
---
```